# Live and Fixed Settings in Anthropic's Sandbox Runtime: A Comparison

Anthropic's Sandbox Runtime (`srt`) can accept new configs during a run through `--control-fd`, a descriptor that carries one JSON config per line. Once the command is running, an accepted line changes some settings and leaves others alone. The difference lies in when each setting is read.

| Setting | Effect once the command is running | Reason |
|---|---|---|
| `network.allowedDomains`, `deniedDomains` (with `deniedDomainReasons`) | Next connection, on every platform | The proxy consults them per request |
| `deniedResolvedAddresses` | Next connection, on every platform | The resolved-address check is rebuilt from the same line |
| `network.mitmProxy`, `network.tlsTerminate.excludeDomains` | Next connection | The proxy reads them per request too |
| `credentials.sigv4` | Next request, provided srt started with a `credentials` block | The signing hook is installed only then, and reads policies per request |
| Filesystem rules | None | Already in the seatbelt profile, bubblewrap argv or Windows ACEs |
| Credential masks | None | Built when the command was wrapped |
| `network.parentProxy`, and whether TLS is terminated at all | None | Captured by the proxy servers when they started |

TLS termination appears on both sides of the table. The list of excluded domains can be updated during a run, while the choice to terminate TLS at all cannot.

Windows has one additional behavior, which concerns the file-access set, meaning `filesystem.*` together with `credentials.files`. `srt` notices a line whose set differs from the one applied at startup, but it says so only under `SRT_DEBUG`. The ACL (access control list) grant is session-wide, so the startup set stays in force. The remainder of the line is applied as the table shows.